The tool-call test checks a Claude Enterprise MCP tunnel end to end with a member of your organization. That member finds the connector in their connector settings in claude.ai, clicks **Connect** to sign in, and asks Claude to use one of the connector's tools. Read the `mcp-proxy` log within 2 minutes of the call. With several clusters or hosts, read each log and repeat the call until every one shows a new line, unless your procedure names the install to test.